Customer preferences gathered by a wine-club recommendation agent live in memory store files, and the developer doesn't want to lose the latest ones while redeploying an old release of self-hosted Claude Managed Agents on Docker Compose. Clients are already stopped, and he is tempted to shut the stack down straight away.

A short pause comes first so that idle sandboxes can save their memory store files. The wait is 1 minute longer than `CMA_SANDBOX_MAX_IDLE` in the new `.env`, which comes to 2 minutes by default.

In the new Compose directory, he then stops the sandboxes, followed by the rest of the stack:

```bash
docker compose stop sandbox
docker compose down
```

In the old Compose directory, he starts the stack with a command that waits until the server is ready:

```bash
docker compose up --build -d
```

If it fails, `docker compose logs` is the next command to run.